An IT team that wants to roll out Claude to a whole organization while inference stays in its own environment has four deployment tools from Anthropic: per-user SSO (single sign-on), MDM (mobile device management) policy templates, an offline installer option, and an M365 (Microsoft 365) connector able to run entirely on the device. These come with Claude Desktop as offered through AWS, Google Cloud, and Microsoft Foundry, announced June 22, 2026.